The Claude Tag API returns `cmek_operation_unsupported`, with status `400`, to an organization that uses customer-managed encryption keys (CMEK). Through this API, such an organization can't add repositories or plugins to a Bundle. Adding or updating credentials or domain entries is refused as well. The organization's Anthropic account team can say what it is able to change. The API is a beta and serves Claude Enterprise organizations only.